A museum's collections database sits behind an MCP server maintained by one part-time developer. Told that curators' AI agents will soon connect under their own identity, she budgets two weeks for an agent-specific token parser.

She can drop it from the plan. With workload authorization grants in Claude Managed Agents (beta, available by request), Anthropic sends the grant, a short-lived JWT naming the agent and its organization, to the token endpoint of the museum's OAuth authorization server. That server verifies the grant and returns a bearer token with its audience restricted to the requested `resource`.

The MCP server then validates that access token as it would any other, with no special handling. Its own prerequisites are separate: it implements MCP authorization, uses the streamable HTTP transport, and has a public `https` URL on the default port.